Some applications on Claude Platform need a single response to a single request, and others need low-level control over how an agent operates. In both cases the developer is best served by talking to Claude models directly. That approach means the application's code implements the tool loop, keeps track of the conversation history, and supplies its own sandbox. The interface that works this way is the Messages API.